**A developer moving a service into containers writes:** My understanding is that environment variables are the final word on tracing config for the Anthropic Java SDK, so I plan to drop everything into the container env. Anything I'm missing?

**Answer:** Two things. First, a client reads the OpenTelemetry environment variables only when it is built with `fromEnv()`, as in `AnthropicOkHttpClient.fromEnv()` or `AnthropicOkHttpClient.builder().fromEnv()`. A client built without it does not read them.

Second, the environment is not the final word. Three system properties take precedence over it:

- `anthropic.openTelemetry`
- `anthropic.openTelemetryTracesContentMode`
- `anthropic.openTelemetryTracesMaxContentBytes`

Check whether the service sets any of these properties, because a value there overrides what the container environment supplies.